Tomás writes the pre-deployment scripts for a state water department, and Claude Desktop for Claude for Government ships to the Windows fleet next month. He wants one step that gets every PC ready for the virtual machine the app manages.

That step is enabling an optional Windows feature, **Virtual Machine Platform** (`VirtualMachinePlatform`), on every device ahead of rollout. Cowork, the agentic workspace in Claude Desktop, and Advanced file analysis in Chat both depend on the virtual machine. One way to enable the feature is this command, run from an elevated PowerShell session:

```powershell
Enable-WindowsOptionalFeature -Online -FeatureName VirtualMachinePlatform -All -NoRestart
```

The feature takes effect only after a restart, so Tomás schedules one for each device once the command has run. He finishes both steps before Claude Desktop reaches users.